# Planning ahead: Safety Cases access when joining a parent organization

Placing a Claude Console organization under a parent organization affects the keys that call the Safety Cases API on Claude Platform. The API is in beta, belongs to the Compliance API, and lets an organization's tools handle the Safety Cases that Anthropic sends. Three points belong in the change plan.

**Existing keys stop working.** Console Admin API keys created before the join lose their Safety Cases access, and the API answers them with 403. Schedule the creation of another Console Admin API key for after the join.

**A new key's reach stays the same.** It covers the Safety Cases of its own organization only, even with a parent in place. It remains a full Console Admin API key that can also, for example, manage workspaces.

**Other keys may come into play.** Where the API is available, a key with `read:org_audit` reads its own organization's Safety Cases and Safety Notices only if that organization has a parent, which is the condition that the join meets. In some organizations, keys with `read:org_audit` or `read:compliance_user_data` can also read flagged messages, and some of them do so for every organization under their parent.

To verify the replacement key, list Safety Cases. With the Python SDK:

```python
import os
import anthropic

client = anthropic.Anthropic(api_key=os.environ["ANTHROPIC_ADMIN_KEY"])

for case in client.beta.compliance.review.cases.list(limit=100):
    print(case.id, case.status.type)
```

A 200 response proves that the key can list Safety Cases, even when the loop prints nothing because the list is empty. Each request to this API has to include the `anthropic-version` header.